Threshold compaction (`compact_20260112`, beta header `compact-2026-01-12`) in the Claude Messages API summarizes older context into a `compaction` block, and the API ignores content before that block. Developers can normally keep the earlier messages or drop them manually. With async tools, only keeping the original messages and letting the API remove the compacted content is always safe, because a tool call can still be running at the `compaction` block.